At kickoff, the person running a Claude Enterprise rollout can take stakeholders through a plan that shows each decision and its owner. Learners in Claude Academy's "Deploying Claude Enterprise with Confidence" build that rollout plan gradually, adding to it with each lesson from the first one onward, and they keep it afterward. While it is being filled in, the course calls it the work-along companion.